StockPilot, the inventory agent from Anthropic's Code with Claude 2026 Workshop W5, is set up with these commands:

```bash
git clone https://github.com/anthropics/cwc-workshops && cd cwc-workshops/agent-decomposition
uv sync
cp .env.example .env
uv run seed
uv run evals --agent before
```

After copying the example file, the participant adds an `ANTHROPIC_API_KEY` to `.env`. The `seed` step generates simulated inventory data covering 250 SKUs, and the last command runs the baseline evals against the original agent.